An engineer at a car-rental marketplace is Project Owner on a Google Cloud project and assumes that covers everything needed to set up a company-owned bucket for Claude safety data, including an organization policy change.

It covers only the project. Customer-owned storage on Google Cloud Storage, part of Enterprise Frontier Safeguards (EFS, in beta on Claude Platform), keeps a workspace's Sealed Safety Data in your own bucket. On the project, setup needs Project Owner or else all four of these roles:

* `roles/storage.admin`
* `roles/cloudkms.admin`
* `roles/iam.roleAdmin`
* `roles/serviceusage.serviceUsageAdmin`

Policy changes call for a separate role, `roles/orgpolicy.policyAdmin`, granted on the Google Cloud organization. Project Owner doesn't include it, so the engineer must get that role or involve a colleague who holds it.